Nothing crashed during the eval of a Claude-powered game-quest dialogue generator, so the developer takes its eight zero scores as bad writing. Opening the transcripts, she finds blank outputs in five and a note that retries ran out in the other three.

A zero doesn't always mean that the model failed. Some harnesses (the code that runs an eval) *score* an infrastructure failure instead of raising an error. The `/claude-api hillclimb` workflow, which tunes an app against a fixed eval, puts such cases in its harness/infra bucket when sorting failures by root cause. They are recognizable by infra markers in the transcript: retries exhausted, stall ceilings, empty outputs. The harness needs fixing, and because these zeros are already counted in the score, a rule for handling them has to be decided before scores from different rounds are compared.